`error.unvalidated::<Message>()` is called on the error inside `CallError::Decode`, which the Anthropic Rust SDK (beta) returns when a Claude API response doesn't match its type. The method returns an `Option`. The value inside is read one field at a time through fallible methods, so the ID comes from `message.id()?` instead of the struct field `message.id`.

```rust
match client.messages().create(params).await {
    Ok(message) => println!("{}", message.id),
    Err(CallError::Decode(error)) => {
        if let Some(message) = error.unvalidated::<Message>() {
            println!("{}", message.id()?);
        }
    }
    Err(error) => return Err(error.into()),
}
```